# How to recognize background work from Agent and Bash results

Two built-in Claude Code tools accept a `run_in_background` input: `Agent`, which launches a subagent, and `Bash`, which executes a command. A Python Agent SDK application can tell from `UserMessage.tool_use_result` whether the work is still going.

**Step 1. For `Agent`, read `status`.** A value of `"async_launched"` marks a background task, `"completed"` marks a finished one, and `"remote_launched"` marks one that Claude Code dispatched to a cloud session. In the remote case, show the user `sessionUrl` and keep `taskId` as the identifier.

**Step 2. Note the model at the handoff.** On Claude Code v2.1.212 or later, `resolvedModel` in an `async_launched` result is the model in use when the agent went to the background. If the model was swapped earlier, this key reflects the swap.

**Step 3. For `Bash`, look for `backgroundTaskId`.** This optional key holds the background task's ID when the command is running in the background. The same output includes `interrupted`, which says whether the command was interrupted, and the optional `isImage`, which says whether `stdout` contains image data.

```python
def agent_is_elsewhere(result):
    return result["status"] in ("async_launched", "remote_launched")


def bash_task_id(result):
    return result.get("backgroundTaskId")
```

**Step 4. Allow for the time limit.** From Claude Code v2.1.285, a `Bash` call with `run_in_background` treats `timeout` as its background time limit. Leaving it out gives 1800000 ms, and the cap is 7200000 ms unless raised. Foreground commands follow a separate rule: the default ceiling is 600000 ms, and larger values are clamped.